The current time and a size above zero are the two things to look for after saving a replacement connect token on a Docker Compose host of a Claude Enterprise MCP tunnel. Working in the deployment directory, with the new token read into `TOKEN`, you pipe it into place and then list the result:

```bash
printf %s "$TOKEN" | sudo install -m 0400 -o 65532 -g 65532 /dev/stdin data/connect-token
sudo ls -l data/connect-token
```

The file that receives the token, and that the listing checks, is `data/connect-token`.